Livestream auctions move fast, and the team behind one such app has a single switch for bidder comments: hide or show. They want clear abuse removed instantly and doubtful remarks checked by staff. Asking Claude through the Claude API for a risk level instead of a yes-or-no verdict gives that flexibility. The prompt defines a scale of 0 (no risk), 1 (low), 2 (medium) and 3 (high), and the app chooses an action for each number.

```python
def route(risk_level):
    if risk_level == 3:
        return "block"
    if risk_level == 2:
        return "human_review"
    return "publish"
```

This Python routing belongs to the app, so the team can make moderation more or less aggressive by moving the thresholds. The score can also feed account-level rules, for example flagging a user for human review after many medium-risk messages while high-risk ones are blocked automatically.